An analysis from Claude comes back thin even though thinking is in use, and the instinct is to add a line asking for step-by-step reasoning. On the Claude API, the prompt is the second thing to adjust, not the first. Thinking already handles the stepwise work, which is why a prompt should begin without that line. Guidance about thinking can be added to the prompt afterward, but the initial fix is to increase the setting that determines Claude's token spending on the response: effort.